When a vendor's bill arrives for reordered stock, the match, the cash check and the payment gate are all run by the `/pay-the-bills` command in Anthropic's Small Business plugin. That leaves the earlier reordering step with no payment role. Its instruction to Claude is "Do not pay anything here," and the purchase orders it produces are only staged. That earlier step is the plugin's restock skill.